Glean is a partner product listed in the Claude Marketplace, where it appears under the label "Context platform for enterprise AI" and is marked as powered by Claude. Its listing says that Glean turns company context into answers and action through two components. Glean Assistant helps employees find answers using company knowledge, and Glean Agents complete multi-step tasks across connected apps.